**Preventing skipped validation in a Skill**

Validation is a part of a complex task that Claude should not pass over. When writing an Agent Skill, a package of instructions built around a `SKILL.md` file, the author guards against that by dividing the operation into clear steps in a fixed order. In PDF form filling, validating the field mapping is Step 3, filling the form is Step 4, and verifying the output is Step 5, so each check has an explicit place. An ordered sequence of this kind is called a workflow.